**`isLocalDevMcpEnabled`**

`isLocalDevMcpEnabled` is a Claude Desktop policy key, installed on each computer by a device management tool. Set to `false`, as in Anthropic's sample policy for Cowork (local mode) under the HIPAA configuration, it prevents members from adding local MCP servers to chat or Cowork. Local MCP servers that plugins provide stop loading too, and this includes plugins that the organization distributes. Claude Desktop also skips the setup that connects it to the Claude in Chrome extension.